The `portfolio-pulse` skill is part of EULER for Partner Managers, a plugin in the Claude marketplace for partner-relationship managers. It calls EULER MCP tools to generate a pulse of a customer's entire partner portfolio that fits on one screen. That pulse shows totals, top performers, who needs attention, and coverage gaps.